The Brevo plugin, according to its Claude marketplace listing, gives a user several ways to examine data in their Brevo account once it is connected to Claude. The user can analyze how email campaigns performed, review the results of A/B tests, look up contacts and explore audience segments. The listing says this happens in plain language and without leaving the conversation with Claude.